Does a Claude API request still need an opt-in header for a given tool feature? Two dates in February 2026 answer that for several of them. From February 5, no model or platform required a beta header for fine-grained tool streaming. From February 17, requests needed none for the web search tool, the web fetch tool, the code execution tool, the memory tool, or tool use examples.